`user.interrupt` is the event type that interrupts a running session in Claude Managed Agents, a beta feature of Claude Platform. Over raw HTTP, it is posted to the session's events endpoint inside the `events` array, and in this pattern the event has no field other than `type`.

```bash
curl -X POST https://api.anthropic.com/v1/sessions/$SESSION_ID/events \
  -H "Content-Type: application/json" \
  -H "x-api-key: $ANTHROPIC_API_KEY" \
  -H "anthropic-version: 2026-10-21" \
  -H "anthropic-beta: managed-agents-2026-04-01" \
  -d '{
    "events": [
      {
        "type": "user.interrupt"
      }
    ]
  }'
```

`$SESSION_ID` holds the ID of the session to interrupt, such as `sesn_abc123`.